**How a missing `ssh-keygen.exe` shows up in Claude Desktop**

A Windows device without `ssh-keygen.exe` can report the problem in more than one way during an SSH remote session. Besides failing host key verification, Claude Desktop may show a card of the "Host needs the OpenSSH client" kind. When the problem takes that form, running the connection test gives the result "Host key can't be checked".